**Inline card (MCP Apps)**

An inline card is an MCP App display mode: a compact component embedded directly in the Claude conversation, which should be kept focused. Use an inline card for:

- Status updates and confirmations
- Simple data displays or selections
- Brief summaries with optional expansion
- Quick actions that continue the conversation

MCP Apps are interactive interfaces that appear within Claude's conversational flow.